Every rubric for a Claude Managed Agents (beta) outcome is written in markdown and describes per-criterion scoring. It is required, so an outcome, the end result a session works toward, cannot be defined without one. An example rubric for a DCF model sorts its bulleted criteria under five headings: Revenue Projections, Cost Structure, Discount Rate, Terminal Value and Output Quality. It opens like this:

```markdown
# DCF Model Rubric

## Revenue Projections
- Uses historical revenue data from the last 5 fiscal years
- Projects revenue for at least 5 years forward
```